Pods are the small sub-teams within the Claude Code team. Fiona Fung said at Code w/ Claude SF 2026 that, as the team's norms changed with agentic coding, some aspects were mandated as team principles and others were left for pods to figure out on their own. Within those few rules each pod had a lot of agency. It could adapt how it used Claude for triage, how it ran any planning rituals or standups, and which workflows got "Claudified" first.